One evening was enough for an entire backend to be rewritten, and the Code with Claude session description on claude.com credits this to the codebase's boundaries: it happened "because the boundaries were right." The account belongs to the session on coherence at Claude Code speed, and the person behind it is the founder of Elisa, a Claude Code hackathon-winning project.